Two product managers at a healthcare software firm disagree. One wants whichever AI model performs best; the other cares most about whether customers will trust the company behind it. They look for someone who faced the same choice. Kyna Fong, CEO and co-founder of Elation Health, explains hers on Anthropic's healthcare solutions page: "We chose Claude, powered by Anthropic, for the strength of its model and its reputation for responsible AI. That balance of performance plus trust was a decisive factor." By Fong's account, Elation Health did not pick one consideration over the other. Model strength and a reputation for responsible AI both counted, and the balance between them decided the matter. The product managers can find more through the "Read story" link that accompanies her quote.